**Code review: a script that collects pending user profiles**

This bash script calls the Claude API's beta List User Profiles endpoint, `GET /v1/user_profiles`, to print the ID of every profile whose `enforcement_status` is `pending`.

```bash
args=()
while true; do
  resp=$(curl -s -g -G "https://api.anthropic.com/v1/user_profiles?enforcement_status[]=pending" \
    "${args[@]}" \
    -H 'anthropic-version: 2026-10-21' \
    -H "Authorization: Bearer $ANTHROPIC_API_KEY")
  echo "$resp" | jq -r '.data[].id'
  [ "$(echo "$resp" | jq '.data | length')" -lt 20 ] && break
  args=(--data-urlencode "page=$(echo "$resp" | jq -r '.next_page')")
done
```

**What is right.** The first request omits `page`, and each later one sends the previous response's `next_page` cursor as `page`. The filter value is valid, since `enforcement_status[]` accepts `unrestricted`, `pending`, `restricted` or `banned`, and it can be repeated to match any of several.

**Blocking: the exit test.** The number 20 comes from the default of `limit`, but `limit` is only a maximum. With the enforcement filter set, the service looks at a bounded number of profiles on each request, so a page with three matches, or zero, can still have a `next_page`. The script would quit early and miss profiles. Only a null cursor marks the end, so the test should be:

```bash
  [ "$(echo "$resp" | jq '.next_page')" = "null" ] && break
```

**Blocking: no error check.** A filtered request fails with `overloaded_error` when some profile's enforcement actions are momentarily unreadable. The script has to detect a failed request before it tests the cursor, because `jq` also prints `null` for a missing field and a failure would pass for a finished listing.

**Optional.** `limit` accepts 1 to 100, so `limit=100` permits larger pages than the default.